The `citations` field is mandatory on every `search_result` block sent to Managed Agents on Claude Platform, and its `enabled` value should be `true`. A `search_result` block holds your text along with its source and title, and Managed Agents takes it only within tool results. A correctly configured block looks like this:

```json
{
  "type": "search_result",
  "source": "https://example.com/article",
  "title": "Article Title",
  "content": [{ "type": "text", "text": "The actual content of the search result..." }],
  "citations": { "enabled": true }
}
```